An agent session that has gone idle may have finished its work, or its turn may have been stopped by a safety classifier for a possible policy violation. In Claude Managed Agents, where streaming refusals are a beta feature on the Claude API and Claude Platform on AWS, the test is an either-or comparison: the turn counts as refused when `"refusal"` appears in `stop_reason.type` or in `stop_details.type`. Both values are read from the `session.status_idle` event, shown here already parsed into a Python dictionary:

```python
def turn_was_refused(event: dict) -> bool:
    reason = event.get("stop_reason") or {}
    details = event.get("stop_details") or {}
    return reason.get("type") == "refusal" or details.get("type") == "refusal"
```